**Q: I didn't make it to Anthropic's San Francisco developer conference in 2026. Was there one big idea running through it, or was it a grab bag of talks?**

Anthropic said there was a single thread. Its May 12, 2026 recap of Code w/ Claude SF 2026 carried the title "Building on the AI exponential," and it stated that every session circled the same shift. That shift had two parts, in Anthropic's telling. First, the distance between an idea and production software is narrowing. Second, the teams getting the most leverage are "designing for the AI exponential—not reacting to it." Both statements are Anthropic's own characterization of what the sessions had in common.